Buffering explains why tool arguments can lag in a streamed Claude API response. Unless a tool opts out, the API buffers each tool-input parameter, and the `input_json_delta` data that carries the input lands in a single burst at the end. Running the TypeScript SDK's beta tool runner with `stream: true` does not remove that buffering, because the opt-out is set on the tool itself. The setting is `eager_input_streaming: true`.